Every Friday, the lead of a small team building a travel itinerary planner checks costs by hand to catch the prototype environment overspending. Claude Platform can cap that monthly spending instead, through a workspace spend limit. A workspace is a separate division of the organization's API usage, here the one holding the prototype.

The setting lives in the Claude Console at `platform.claude.com/spending/spend-limits`. Under **Workspace limits**, she picks the prototype's workspace from the dropdown menu, then clicks **Set limit** or **Adjust limit** beside **Monthly spend limit**.

For an earlier warning, email alerts can go out when spending reaches an amount she chooses. They are available if Anthropic bills her organization directly. In that case she clicks **Add notification** or **Edit** beside **Email notifications** and sets the amount.